To have Claude Desktop ask users before trusting bootstrap-delivered settings, administrators of third-party (3P) deployments had to act after v20.10192.0, released 2026-12-29. They needed to choose Ask each user in Setup and then re-export the profile. That choice sat beside Not set and Trust in the new menu for "Trust bootstrap-delivered settings".